**Where a newly found connector fix belongs**

A fix written into a single skill would not reach the other skills that use the same connector. Anthropic's small-business plugin avoids this by sorting discoveries into two places. A trap in how a connector behaves is recorded in that connector's trap file, with `gmail-inbox-traps.md` and `quickbooks-report-traps.md` as examples. A call that failed because of its shape and then worked on retry is recorded once, in a plugin-wide file limited to shape, so all relevant skills benefit immediately. That shared file is `connector-call-shapes.md`.